**Q: Is there a ready-made example of a Claude Code agent that writes unit tests, and when is it supposed to kick in?**

Yes. The AI-Assisted Agent Generation Template, part of the agent-development skill in the plugin-dev plugin (GitHub repository anthropics/claude-plugins-official), includes a sample with the identifier `test-generator`, saved as `agents/test-generator.md`. Its `whenToUse` field, the prose that becomes the agent file's `description:`, names two typical triggers. One is proactive test generation after the assistant writes new functions. The other is an explicit user request for tests on a specific module. The field opens with "Use this agent when the user asks to generate tests, needs test coverage, or has written code that needs testing" and closes by pointing to the "When to invoke" heading in the agent body.